**`enabled_via_override` on `claude_code.feedback_survey`**

`enabled_via_override` is an attribute of Claude Code's `claude_code.feedback_survey` OpenTelemetry event, present on `session` survey events (the "How is Claude doing?" rating prompt). It is `true` when `CLAUDE_CODE_ENABLE_FEEDBACK_SURVEY_FOR_OTEL` is set. Claude Code emits the value as a Boolean, not a string. Filtering on the attribute confirms that the override is applied across a fleet.